**Research tools in Claude for Legal**

Claude for Legal, the plugin collection at `anthropics/claude-for-legal`, advises users to begin by connecting a research tool. Its README gives two reasons: everything else is better with one, and citations are unverified without one. The plugins carry citation guardrails, and those guardrails look for four research tools in particular: CourtListener, Trellis, Descrybe and Solve Intelligence. They are reached as MCP (Model Context Protocol) connectors.